An auction house streams live bidding through its own browser video room, and Lucas, the contractor who maintains it, has only a few minutes before the next sale. He wants a short list of checks he can run beforehand, and something to follow if the room misbehaves.

His room uses the Zoom Video SDK for Web, the JavaScript library for custom video sessions. The partner-built Zoom plugin for Claude, in the anthropics/knowledge-work-plugins repository, includes a video-sdk/web skill for that SDK, and the skill lists a file under Operations that fits his need: RUNBOOK.md, described as a "5-minute preflight and debugging checklist."

Lucas can open RUNBOOK.md, which sits next to the skill's SKILL.md in skills/video-sdk/web, and work through it before going live or while debugging. If an error code appears, the skill directs him to a separate file, troubleshooting/common-issues.md, for its meaning.